A workspace that uses Enterprise Frontier Safeguards (EFS) must never receive protected health information (PHI). EFS is Anthropic's beta Zero Data Retention offering for eligible organizations that use Claude's most capable models. It has two limits that rule PHI out: it is not a HIPAA-eligible service, and it is not covered under the organization's Business Associate Agreement (BAA).